**How outside text could upload a file from your machine**

One leading character is enough to turn text into a file read. If a value supplied by someone else lands in a stdin body for the `ant` CLI and its string starts with `@`, `ant` replaces it with the contents of the local file it names and sends that to the Claude API. The mechanism is the `@file` reference, a convenience for inlining your own files, and it becomes a leak when the string isn't yours. Before building such a body, escape the leading `@` in those strings. In JSON the escaped form is written `\\@`.